An analyst reconciling quarterly figures ends every prompt to Claude with "please be very careful and double-check everything." For quick lookups she types "keep it fast." She would like something steadier than pleading in either direction.

Claude has a setting for this called effort, found in the model menu next to the send button. Effort signals how hard the chosen model should work. When she raises it, Claude thinks longer, makes more tool calls and checks more of its work before answering, which fits the reconciliation. When she lowers it, Claude takes a quicker, more direct pass and comes back sooner, which fits the lookups. The model stays the same in both cases. Higher effort has a price: responses are more thorough, but they take longer and use up the usage limit faster.